Three event types are handled by a Python client that drives a Claude Managed Agents (beta) session with a custom tool. Replies come as `agent.message`, printed by joining `block.text` for each block of type `"text"`. Tool requests come as `agent.custom_tool_use`. Idleness comes as `session.status_idle`, which ends the loop only when `event.stop_reason and event.stop_reason.type == "end_turn"` holds. The client sorts them with `match event.type:`. Before sending the `user.message`, it opens the stream using `with client.beta.sessions.events.stream(session.id) as stream:`.